# The Session Coordinator in Zoom Video SDK macOS apps

The Zoom plugin is a partner-built Claude plugin for planning, building, and debugging Zoom integrations, kept in Anthropic's knowledge-work-plugins GitHub repository. Its Video SDK skill includes a page titled "macOS Architecture Concept", which lays out how an app built on the Zoom Video SDK for macOS is organized.

One component, the Session Coordinator, sits in the middle of that layout. The user interface consists of AppKit/SwiftUI views, and those views talk to the coordinator. From there, two outbound connections follow: the coordinator calls the Zoom Video SDK for macOS, and it also calls a Token API.

Information comes back along a separate path. The SDK emits a delegate/event stream, and that stream flows into the Session Coordinator. The coordinator in turn drives the view/window render state. Calls and events therefore form a loop that starts at the coordinator, passes through the SDK and its event stream, and ends at the coordinator again.

This arrangement matches the first item in the plugin's design guidance: "Centralize SDK access in a coordinator/service boundary." In the architecture as the plugin describes it, the only connection leading into the SDK comes from the Session Coordinator. The AppKit/SwiftUI views have no direct link to the SDK or to the Token API, and the event stream has no direct link to the render state. Each of those routes passes through the coordinator.